**Q: We run multilingual events, and I figured the Zoom Meeting SDK's interpretation controller would cover sign language too. Does it?**

No, sign language has a controller of its own. The Zoom plugin's singleton hierarchy guide (anthropics/knowledge-work-plugins) assigns language interpretation channels to `IMeetingInterpretationController`, obtained with `GetMeetingInterpretationController()`, and sign language interpretation to `IMeetingSignInterpretationController`, obtained with `GetMeetingSignInterpretationController()`.

Text is handled by a third one: `IClosedCaptionController` covers closed captions and live transcription. Its getter is `GetMeetingClosedCaptionController()`, which includes "Meeting" even though the interface name does not. All three are Windows-only controllers, meaning feature objects fetched from the meeting service.